Removal happens in stages inside an Amazon S3 bucket that serves as customer-owned storage in the Enterprise Frontier Safeguards (EFS) beta. First, Anthropic's maintenance role deletes the object, which adds a delete marker and leaves the previous version in place. Next, at least 3 days on, the lifecycle rules permanently delete that version. Last, those same rules take away the marker. The staged process follows from the fact that the bucket keeps versions.